**Timeline: from setup to the next sweep in crm-autopilot**

This timeline follows standing mode, the scheduled sweep of the crm-autopilot skill in Anthropic's small-business plugin.

**At setup.** The skill has Claude ask about cadence a single time and then leave it alone. Weekly or twice-weekly runs fit most businesses, depending on how often the owner talks to customers. Daily is usually too frequent, since too little new activity turns the report into noise.

**Step 1.** The run pulls everything since the last one: new call transcripts, completed calendar events, and mail sent to and received from external contacts.

**Steps 2 and 3.** Each item is resolved to a contact and a deal, and the activity is logged.

**Step 4.** Structured fields are extracted and updates are proposed. A recorded sales call is the skill's highest-value input and yields seven fields: next step (what and by when, usually said in the last two minutes), who owns that step, budget signal (any number, even in passing), timeline, objection, other people and competitor mentioned. The skill says the objection is often the most useful of these, and that someone named but absent from the call is usually a decision-maker.

**Step 5.** Quiet deals are found and the next touch is drafted. Quiet means 14 or more days without activity, or still open past the close date. Ranking goes by value, then by length of silence, because owners act on three deals and ignore twenty.

**Steps 6 and 7.** The next-step queue is refreshed, and the report tells the owner what needs them.

**For the next sweep.** The run's timestamp is recorded as the starting point. A meeting logged twice would be a visible error that clutters the record the owner relies on.